`bash_command_class` and `bash_argv0` describe Bash tool calls on the `claude_code.tool` span in Claude Code's OpenTelemetry traces (beta). Both require Claude Code v2.1.268 or later, and both look at the command's first program after wrappers such as `sudo`. `bash_command_class` gives a category from a fixed list, such as `vcs` or `package_manager`, while `bash_argv0` gives the program name, such as `git`. Each reports `other` when the program is outside the list. `bash_command_class` is `unparsed` when the line can't be parsed.